A developer at a freight brokerage built an agent on the Claude Messages API that looks up carriers one after another. Short jobs are cheap, but a job with thirty lookups costs far more than she expected, and she suspects a billing error.

The bill is working as designed. An agent that uses tools sends everything again on every request: the tool definitions, the system prompt, the question, and every tool result so far. All of that counts as input tokens, and each token is billed, so an old result is paid for over and over.

Two features cut different parts of this cost. Programmatic tool calling keeps tool results out of what Claude reads, because a script handles them and only its printout reaches Claude. Prompt caching stores a repeated request prefix, such as the tool definitions, so that reading it again costs far less.